In the Makefile of a parking-garage FAQ bot, one line exports an Amazon region, and a comment beside it says "send Claude calls through AWS". The terminal commands that follow aren't reaching AWS at all.

`AWS_REGION` alone doesn't switch Anthropic's `ant` CLI to Claude Platform on AWS. Any one of three things selects the platform: the workspace ID (`ANTHROPIC_AWS_WORKSPACE_ID` or `--aws-workspace-id`), the `--aws-region` flag, or an AWS API key. The region flag is a selector, while the region variable isn't.

The standard setup uses a pair, either `--aws-region` with `--aws-workspace-id` or the two variables:

```sh
export AWS_REGION="<region>"
export ANTHROPIC_AWS_WORKSPACE_ID="<workspace-id>"
ant auth status
```

This requires `ant` 1.42.0 or later, and a newer version for `ant apply`. Other credentials, `ANTHROPIC_API_KEY` among them, outrank these settings, so the final command should show AWS as active.